**Finding the specific failure in a Claude SDK error**

To learn which specific failure an API response reports, code using a Claude SDK reads `error.details.error_code`. It is one of four values available on any error raised for an API response, regardless of the error's class; the other three are `error.type`, `error.message` and `error.details`. The requirement to expose them belongs to the Claude SDKs' shared rules, written down in Anthropic's anthropic-sdk-rust CLAUDE.md.